# How to replace `wag` credentials with the `ant` CLI after a rollback

Use this procedure when self-hosted Claude Managed Agents has been rolled back to a release that includes workload authorization grants (WAG, beta). With grants, the server obtains an OAuth access token for each agent, and a `wag` vault credential names the MCP server and scope. The procedure assumes that you saved each active credential's record beforehand, and that the credential and authorization server hosts are still removed from the `mcp` lists and `CMA_MCP__ALLOWED_HOSTNAMES`.

1. Set `agent_identity.wag` on the release.
2. Compare each vault with your saved records. Should an error tell you to delete a credential whose record you saved, don't. That credential and its vault stay in place.
3. Replace each missing or changed credential with the steps for giving an agent access. The `--beta` flag replaces the default beta, so name both. Pass `auth` in `--auth`, because some `ant` releases drop `scope` from standard input with no error.

```bash
ant beta:vaults:credentials create \
  --vault-id vlt_011CZkZDLs7fYzm3hXhGLUvx \
  --display-name Tickets \
  --beta managed-agents-2026-04-01,self-hosted-2026-12-01 \
  --auth '{type: wag, mcp_server_url: "https://mcp.example.com/tickets", scope: "tickets:read"}'
```

4. Check the response for the scope that you sent.
5. If you restored from a backup, repeat every deletion made since that backup. Stop an agent's access again wherever you had stopped it.
6. Return the hosts to the `mcp` lists, to `CMA_MCP__ALLOWED_HOSTNAMES` and to any other setting you removed them from. Do this only after the earlier steps are finished.